A junior developer at a game studio, Hana, is writing a small helper that checks a build bot's standing in the team's workspace. She is unsure whether to send a JSON body, a query string, or names.

For Get Service Account Workspace Member in the Claude API's beta organization API, both identifiers go in the URL path, and both are strings:

- `workspace_id` is the ID of the workspace.
- `service_account_id` is the ID of the service account, here the build bot.

They fill the two placeholders in this route:

```
GET /v1/organizations/workspaces/{workspace_id}/service_accounts/{service_account_id}
```

The workspace ID comes first, after `workspaces/`, and the service account ID comes last, after `service_accounts/`. Hana's helper also has to send an OAuth access token with the `org:admin` scope; an Admin API key is not accepted.